**Limit resets in Claude: the three types**

A limit reset is an offer that Claude gives occasionally to eligible plans. Using one restores usage, and the type of reset shown decides which usage comes back. Three types exist.

The **five-hour reset** acts on the five-hour session limit. As soon as it is used, that limit is back to full.

The **weekly reset** acts on the weekly usage limit, which also returns to full right away.

The **Fable limit reset** is more selective about weekly usage. It returns the weekly usage that went to Fable models and leaves the weekly usage spent on other models where it is. Its treatment of the five-hour limit is broader. On an account that has a five-hour limit, the Fable limit reset refills that limit completely, and the refill covers usage on other models as well as on Fable models.

| Type of reset | What it restores |
|---|---|
| Five-hour reset | The five-hour session limit, in full |
| Weekly reset | The weekly usage limit, in full |
| Fable limit reset | Weekly usage spent on Fable models, plus the whole five-hour limit if the account has one |

None of the three types moves the weekly schedule. Weekly limits keep resetting on their usual day and time. If an account's weekly limit normally renews on Monday and the person uses a weekly reset on Friday, the limit is full on Friday and the regular renewal still arrives on Monday.